**Getting a credential into a repository- or plugin-supplied MCP helper**

Store the secret in a file or a credential store and have the script read it from there. That is the approach for an MCP header script in Claude Code once credential environment variables have been stripped from it, as happens with project `.mcp.json` and plugin servers. Parsing the secret out of the server address won't work either: if the server's `url` holds the live value of a removed variable like `MY_REGISTRY_TOKEN`, that portion reads `REDACTED` in the `CLAUDE_CODE_MCP_SERVER_URL` value passed to the `headersHelper` command.